`limits.model_call_timeout` is a timeout setting for model calls in self-hosted Claude Managed Agents, with a default of 20 minutes. It serves as the reference value for a model gateway when replies don't stream: the read timeouts of the gateway and of its proxies should match it. Raising those timeouts is also the first step in turning off streaming.